`max_tokens` and task budgets are two Claude API spend controls with different scopes. `max_tokens` is a hard limit on thinking (Claude's reasoning) and text together. Each request of a tool loop has its own, and a value that's too low cuts off the answer. A task budget tells Claude how many tokens a whole agent loop has, so it paces the task. It works as a target and does not cap usage.